`strictKnownMarketplaces` and `blockedMarketplaces`, Claude Code's plugin marketplace allowlist and blocklist, read an owner wildcard (a `github` entry such as `acme-corp/*`, v2.1.223 or later) differently. The allowlist matches only sources written in `owner/repo` form, so a git URL that clones the same repository doesn't match, and it compares the owner case-sensitively. The blocklist matches any spelling, including git URLs that resolve to the same github.com repository, and it compares the owner without regard to case.